# Troubleshooting: type mismatches with Bedrock memory store calls in the Go SDK

These entries cover the beta services `client.Beta.Bedrock.MemoryStores.Memories` and `client.Beta.Bedrock.MemoryStores.MemoryVersions` in the Anthropic Go SDK (anthropic-sdk-go), which manage a Bedrock memory store's memories and their versions.

**Symptom: a variable for the result of `Memories.New` fails to compile after you typed it with "Bedrock" in the name.** The memories service returns types that omit that word: `BetaManagedAgentsMemory`, `BetaManagedAgentsMemoryListItemUnion` and `BetaManagedAgentsDeletedMemory`. `New` creates a memory through `POST /v1/memory_stores/{memory_store_id}/memories`, takes `anthropic.BetaBedrockMemoryStoreMemoryNewParams`, and returns `(*anthropic.BetaManagedAgentsMemory, error)`.

**Symptom: the result of `Memories.List` will not assign to a page of `BetaManagedAgentsMemory`.** Listing calls `GET /v1/memory_stores/{memory_store_id}/memories` with `anthropic.BetaBedrockMemoryStoreMemoryListParams`, and the cursor-paginated page holds `BetaManagedAgentsMemoryListItemUnion` elements.

**Symptom: the result of `MemoryVersions.Redact` does not fit a memory variable.** Redaction acts on a version through `POST /v1/memory_stores/{memory_store_id}/memory_versions/{memory_version_id}/redact`, using `anthropic.BetaBedrockMemoryStoreMemoryVersionRedactParams`. Methods of the versions service return `BetaManagedAgentsBedrockMemoryVersion`, and this name does contain "Bedrock".

Declarations that match the three signatures:

```go
var mem *anthropic.BetaManagedAgentsMemory
var page *pagination.PageCursor[anthropic.BetaManagedAgentsMemoryListItemUnion]
var ver *anthropic.BetaManagedAgentsBedrockMemoryVersion
var err error

mem, err = client.Beta.Bedrock.MemoryStores.Memories.New(ctx, memoryStoreID, newParams)
page, err = client.Beta.Bedrock.MemoryStores.Memories.List(ctx, memoryStoreID, listParams)
ver, err = client.Beta.Bedrock.MemoryStores.MemoryVersions.Redact(ctx, memoryVersionID, redactParams)
```

**Check that the compiler cannot make: the ID after `ctx`.** Every ID is a `string`, so confirm each one by hand. The store's ID goes to `Memories.New` and to both `List` methods. The memory's ID goes to `Get`, `Update` and `Delete` on `Memories`, and the version's ID goes to `Get` and `Redact` on `MemoryVersions`.